**Frame size and compression in Inference hooks**

Frames are the signed requests that Inference hooks (Claude Enterprise only) sends to an AI security server: prompt frames, tool call frames, and file frames. None is compressed, and none exceeds 64 MiB. The size of a file frame, sent for an upload covered by a file check (beta), depends on whether it carries the file. Without content it is small. With content it is about a third larger than the file, which makes about 40 MiB possible under the default size limit of 30 MiB.